SEP-2640, the Model Context Protocol (MCP) Skills Extension created on 2026-04-23, has no archive form, and it acknowledges the cost. An Agent Skill with many supporting files takes one round trip per file, and executable bits and symlinks have no representation. The round-trip cost is limited by how hosts work: they retrieve files only as they are needed. It therefore scales with the files a session actually uses rather than with the size of the skill.